A ski resort's operations software includes an AI agent that writes morning trail reports. Its definition and its cloud workspace are created by a Java class called `Bootstrap`, which someone runs by hand before each season. Changing a sentence of the instructions means editing Java and rerunning that class.

For Claude Managed Agents, the recommended way to provision is to describe agents and environments in files kept under version control, then sync them with the Anthropic CLI:

```
ant apply
```

The CLI takes over creating and updating those definitions, and the resort's Java service keeps only the job of starting sessions with the stored agent ID.

The Java SDK's beta calls `client.beta().agents().create` and `client.beta().environments().create` remain available for situations where provisioning must happen programmatically. When they are used in production, the create call goes in setup and stays out of the request path.